**When exactly does a workspace create, update or archive call count as a sensitive action in the Admin API?**

It depends on the fields you send or on what's attached to the workspace. In a Claude Console organization, `POST /v1/organizations/workspaces` and `POST /v1/organizations/workspaces/{workspace_id}` are sensitive actions when the request includes either of these:

- `external_key_id`, which sets the workspace's external key
- `inference_data_privacy`, which sets its External Storage or human review

For `POST /v1/organizations/workspaces/{workspace_id}/archive`, the condition is the workspace's state: archiving is sensitive when the workspace has External Storage attached.

Each case changes where data is stored or how it's protected, so by default it needs an access token with the `org:admin` scope rather than an API key.